**Decision guide: choosing the right tool in `@zoom/videosdk-react`**

The partner-built Zoom plugin for Claude, kept in Anthropic's knowledge-work-plugins repository, documents the hooks of the Zoom Video SDK's React package. This guide matches common needs to them.

**You want the smallest working call screen.** Use the quick-start pattern. Call `useSession(topic, token, userName)` and `useSessionUsers()`, return a message early if `isLoading` or `isError` is true, and once `isInSession` is true map the participants to `<VideoPlayerComponent key={participant.userId} user={participant} />` within a `<VideoPlayerContainerComponent>`.

**You want to shape how the session is joined or ended.** Pass an options object to `useSession`. Set `waitBeforeJoining` to delay the auto-join, and `endSessionOnLeave` to decide whether the session closes when the host leaves. The same object accepts `disableVideo`, `disableAudio`, `language` (for instance `"en-US"`) and `dependentAssets` (for instance `"Global"`).

**You want to switch video from a button.** Reach for `useVideoState()`, which returns `isVideoOn`, `toggleVideo` and `setVideo`. Choose `toggleVideo({ fps: 30 })` to alternate between on and off, or `setVideo(true, { fps: 15 })` when the state should be set explicitly. Both take `fps`.

**You want details about the local user.** Call `useMyself()`, which returns the local user in the current session. The plugin's example reads two of its fields:

```tsx
const myself = useMyself();

return (
  <div>
    {myself.userName} - {myself.bVideoOn ? 'Video On' : 'Video Off'}
  </div>
);
```

**You want to display screens that people are sharing.** Call `useScreenShareUsers()` to get the IDs of users who are sharing at the moment. Render each as `<ScreenSharePlayerComponent key={userId} userId={userId} />`, and put those players inside `ScreenShareContainerComponent`, which they require.